An instructional coach who supports new teachers hears that they can save materials from Claude into MagicSchool. He assumes MagicSchool's own AI must rewrite or generate the material on the way in, and he wants to explain the process accurately at a staff meeting.

His assumption is wrong. The MagicSchool Connector does not use Raina, MagicSchool tools or MagicSchool AI providers to generate content. Its role is importing: it saves new content that a teacher chooses to send into the MagicSchool Resource Library, where the teacher can access and edit it later. So when a teacher asks, "Save these unit planning notes to MagicSchool so I can reuse them with my class," the connector stores those notes without calling on Raina or MagicSchool's AI providers to produce anything. The feature depends on the organization having enabled the connector.